What separates an alias from a pinned snapshot, and how does either relate to a model ID like `claude-sonnet-5-6`? A developer who meets these terms while setting up Claude Sonnet 5.6 can read about all three in one place, https://platform.claude.com/docs/en/about-claude/models/model-ids-and-versions. That Claude Platform page describes how model IDs work, how aliases work and how pinned snapshots work. Anthropic includes it in the reference links for Claude Sonnet 5.6 under its title, "Model IDs and versioning."